**Q: Our workspace has custom instructions and an environment with a setup script for Claude Tag. In the channel we share with a customer's engineers, none of it seems active. Expected?**

Expected. A channel shared with another company is a Slack Connect channel, and when Claude Tag answers in one, it follows the channel's own instructions but takes no instructions from the workspace or from the **Slack** page under **Claude's access > Channels**. Connections and repositories inherited from those two levels are also absent.

The environment set on the scope doesn't apply either. The session runs on the standard environment instead of the one you chose. These limits hold whether **How should Claude work in channels with guests** is set to **Channel only** or **Full access**.